**Q: To break a PDF into one file per page with pypdf, I assumed the research-agent `pdf` skill keeps a single `PdfWriter` and just saves it repeatedly. Is that how it works?**

That isn't the pattern it shows. The `pdf` skill in Anthropic's claude-agent-sdk-demos research-agent creates a new `PdfWriter()` inside the loop, one for each page:

```python
from pypdf import PdfReader, PdfWriter

reader = PdfReader("input.pdf")
for i, page in enumerate(reader.pages):
    writer = PdfWriter()
    writer.add_page(page)
    with open(f"page_{i+1}.pdf", "wb") as output:
        writer.write(output)
```

`enumerate(reader.pages)` supplies an index with each page. Every fresh writer receives that single page through `add_page` and writes it to its own file, named `page_{i+1}.pdf`, so the outputs are `page_1.pdf`, `page_2.pdf` and so on.